Whether a plugin archive download shows up in the Compliance API Activity Feed depends first on who owns the plugin. For an organization-owned plugin, a download through the Claude Enterprise Plugins API is not recorded. For a member-owned plugin it can be, and each repeat can produce one more entry, yet the files are delivered even if the feed stays empty, so the feed may miss downloads. An entry holds IDs only, no names: the key as `api_actor`, the version, the plugin with its marketplace, and the member who owns it. Its event type is `claude_plugin_archive_accessed`.